**A listing works and a booking fails in the same turn**

One Claude API response may request both `list_calendar_events` and `create_calendar_event`. If the booking raises, a manual Python loop should still answer both requests. The good result and the `is_error` result are collected in a shared `tool_results` list, and history is extended in this order:

```python
messages.append({"role": "assistant", "content": response.content})
messages.append({"role": "user", "content": tool_results})
```

That list ends up complete because each `tool_use` block is executed under its own `try` with `except Exception as exc`.